The execution harness, the data access and the review controls are examples of AI infrastructure that one investment firm built internally, even though the frontier models it uses come from Anthropic. Most of its infrastructure is in-house in this way, according to a statement made in September 2026 by Charlie Flanagan, Chief AI Officer of that firm, Balyasny Asset Management.